Unrestricted domain-wide delegation on a GCP service-account key can impersonate anyone in a Google domain. When such a key is used for Claude Tag, the admin should confine the delegation to the minimum OAuth scopes and to one subject, the agent's virtual user. That user, with an address like `claude@yourcompany.example.com`, has only the needed calendars and folders shared to it. This is the recommended pattern for a Google Workspace connector covering Drive, Calendar, and Docs.